**Console or AWS CLI: comparing the two routes to end-customer ZDR on Amazon Bedrock**

Both routes lead an AWS account into the program that lets you offer zero data retention (ZDR) to eligible end customers, your company's customers. Either way, you request access one time per account rather than per region, and you wait until the admin who accepts Anthropic's terms is ready.

Choose the AWS CLI (2.42.0 or later) when the admin is another person, since it gives you a link to send, when you have many accounts, or when the console won't let you request access.

**Requesting access in the console.** Under **Trusted access programs**, find the **Zero Data Retention for Platforms** card and click **Request access**, then **Generate token**. Copy the application token, click **Continue to Anthropic**, and paste it into the Anthropic Verification Portal when prompted. A missing program or button sends you to the CLI.

**Requesting access with the CLI.**

```bash
aws iam enable-outbound-web-identity-federation

aws bedrock start-trusted-access-program-account-application \
  --program-identifier anthropic-zdr-platform \
  --region us-east-1
```

The first command turns on outbound identity federation, through which AWS confirms to Anthropic that you own the account; `FeatureEnabled` means no change was needed. The second returns an `applicationToken`. If it fails with `ResourceNotFoundException`, the account isn't offered the program, so send its ID to your Anthropic account team.

**Opting in.** After linking and acceptance, clear out all traffic that isn't eligible. In the console, the card displays **Opt in** once Anthropic approves the account; click it, then click it again to confirm. Without that button, use the CLI. Confirm the status `eligible` with the first command below, run the second, and look for `enabled`.

```bash
aws bedrock get-trusted-access-program \
  --program-identifier anthropic-zdr-platform \
  --region us-east-1

aws bedrock put-trusted-access-program-account-enrollment \
  --program-identifier anthropic-zdr-platform \
  --opt-in enabled \
  --region us-east-1
```